**The CDN import in a handler-based MCP App view**

The CDN import of the MCP Apps SDK stays in place when a view, one rendered instance of an MCP App's UI in Claude, registers app tools with the `onlisttools` and `oncalltool` handlers. App tools let Claude change what the open app shows. Handler code written in TypeScript may begin with this line:

```ts
import { App } from "@modelcontextprotocol/ext-apps";
```

A view that loads the SDK from a CDN leaves that line out and uses its existing CDN import.